**Claude Fable 5.1 writing behaviors**

Claude Fable 5.1 can show several writing tendencies worth checking in your output:

- **Writing density:** prose runs long and dense.
- **Formatting in chat:** replies carry less structure than the content needs.
- **Quoting retrieved sources:** summaries reproduce wording from retrieved material without marking it as a quotation.
- **Client-side compaction summaries:** constraints, decisions, or exact details get dropped. Address this by telling the model what to preserve.